Model support for citations, the Claude API feature that returns the document passages behind each claim, covers all active Claude models. The supported list includes `claude-fable-5-1`, `claude-fable-5`, `claude-mythos-5-1`, `claude-mythos-5`, `claude-mythos-preview`, `claude-opus-5-5`, `claude-opus-5`, `claude-sonnet-5-5`, `claude-sonnet-5`, `claude-opus-4-8`, `claude-opus-4-7`, `claude-opus-4-6` and `claude-sonnet-4-6`. The Fable, Mythos, Opus and Sonnet lines are all represented among these model IDs.